Style prompts were tuned against how one model writes, and any new model might handle long-form prose differently. A writing tool that depends on a particular voice therefore has a check to run after an upgrade: re-evaluate those prompts against the new model's baseline. The step applies when moving to Claude Opus 4.8, whose writing leans direct and opinionated, uses emoji sparingly, and contains little validation-forward phrasing.